**Is there any data on whether chain-of-thought makes Claude's classifications steadier under sampling randomness?**

Yes, from one recorded run on the older `claude-haiku-4-5` model. The Claude Cookbook guide "Classification with Claude" used the Promptfoo evaluation toolkit to test RAG (retrieved example tickets in the prompt) with chain-of-thought (step-by-step reasoning before the label) on 68 insurance tickets at five temperatures:

| Temperature | Accuracy |
|---|---|
| 0.0 | 95.59% |
| 0.2 | 95.59% |
| 0.4 | 94.12% |
| 0.6 | 94.12% |
| 0.8 | 95.59% |

The small spread suggests that the reasoning step stabilizes outputs regardless of sampling randomness. These temperature comparisons apply only to that `claude-haiku-4-5` run, since current Claude models do not accept `temperature`.